**Two services, one keep-alive script**

Sergei administers two Claude API services. A factory assistant with a very long equipment manual gets a rush of questions at each shift change, then goes quiet for half an hour. A storefront chatbot gets requests every few seconds all day. He wonders whether both deserve a background job that keeps the prompt ready.

That job is pre-warming: sending the shared prefix (the repeated start of the prompt) with `max_tokens: 0` so it lands in the prompt cache before users arrive. It is worth doing when the prefix is long and traffic comes in bursts, with quiet spells longer than the cache lives, five minutes by default. The factory assistant qualifies, and a one-hour cache is the alternative to a timer there.

The chatbot doesn't qualify. Steady traffic already keeps its cache warm, so a pre-warm only adds a billed request.